So that a follow-on skill does not repeat questions, Claude is told to restate the MCP server's design brief in a single paragraph when it loads `build-mcp-app` (UI widgets) or `build-mcpb` (bundled local server). The other two cases need no handoff and are scaffolded inline: a local stdio prototype, with a flag about upgrading to MCPB, and a remote HTTP server with no UI, built from the portable `references/remote-http-scaffold.md` or the fastest-to-deploy `references/deploy-cloudflare-workers.md`. All of this waits until auth, framework, tool pattern and deployment model are decided. It makes up Phase 5 of Anthropic's `build-mcp-server` skill.